# Worked Example: Setting Up a Multiday Build with Claude Fable 5

A team wants to rewrite its inventory service, a job it considered too large for earlier models. That size makes it a good candidate. Anthropic's advice for Claude Fable 5 is to begin at the hard end of your workload, with a task tougher than you would have given prior models.

**Step 1: hand over the whole job.** The team asks Claude Fable 5 to scope the rewrite, raise its clarifying questions, and then do the work.

**Step 2: write verification into the prompt.** On a long run, self-checking should be requested explicitly. A subagent is a separate agent that receives a delegated task. Verifier subagents that start with a fresh context tend to do better than self-critique, where the working agent reviews its own output. The team starts from this template and replaces both placeholders with its chosen interval:

```text
Establish a method for checking your own work at an interval of [X] as you build. Run this every [X interval], verifying your work with subagents against the specification.
```

**Step 3: open a channel to the user.** The run is asynchronous, so the team defines a client-side tool that shows a message word for word while the agent's turn continues:

```json
{
  "name": "send_to_user",
  "description": "Display a message directly to the user. Use this for progress updates, partial results, or content the user must see exactly as written before the task finishes.",
  "input_schema": {
    "type": "object",
    "properties": {
      "message": {
        "type": "string",
        "description": "The content to display to the user."
      }
    },
    "required": ["message"]
  }
}
```

The application renders `message` in its UI and returns a simple acknowledgement as the tool result. The system prompt must also say when to use the tool, because Claude Fable 5 rarely calls it otherwise.